CI runners and containers that have no SSH key configured for `github.com` can still fetch Claude Code plugins named with the GitHub `owner/repo` shorthand by cloning them over HTTPS rather than SSH. The switch covers installing and updating plugins, plus adding and updating marketplaces through `/plugin marketplace add` and `update`. It is the environment variable `CLAUDE_CODE_PLUGIN_PREFER_HTTPS` with a value of `1`.

```json
{
  "env": {
    "CLAUDE_CODE_PLUGIN_PREFER_HTTPS": "1"
  }
}
```